**One script in my Agent Skill is there mainly so Claude can study its logic. How do I word that differently from a script I want run?**

Choose the verb that matches your intent. These two instructions name the same file but ask for different things:

```markdown
Run `analyze_form.py` to extract fields
```

```markdown
See `analyze_form.py` for the extraction algorithm
```

"Run" tells Claude to execute the script. "See" tells Claude to read it as reference, which is the wording for your case and suits scripts with complex logic. Running is the most common use, and execution is preferred for most utility scripts because it's more reliable and efficient: only the output of an executed script consumes tokens.